A procurement manager is tired of waiting on hardware price quotes and of finding mistakes in them, and he wants to know whether any supplier has improved this with AI. According to Anthropic's case study on World Wide Technology (WWT), routine quotes prepared with Claude came back to WWT's customers faster and with less room for human error. WWT's sales operations team built Claude automations that work across supplier platforms and WWT's own systems. In a pilot on a few programs, covering 300 to 400 quotes a month, a quote that took an advisor 20 to 30 minutes to assemble was ready for that advisor's review in about 5. Built-in validation checked the bill of materials, the list of hardware and software in the configuration, against the customer's request and vendor pricing. The advisors spent more of their time on complex configurations and on supporting sellers and customers.